**What happens between `client.messages.create` returning and having usable moderation data in Anthropic's batch example?**

Two lines of Python. The first picks the first block in `response.content` whose type is `"text"`, and the second hands that block's text directly to `json.loads`:

```python
text_block = next(block for block in response.content if block.type == "text")
assessment = json.loads(text_block.text)
```

No cleanup step sits in between. The work is done in the prompt sent to `claude-haiku-4-5-20251001`, which says "Respond with ONLY a JSON object" and "Do not include markdown formatting or code fences in your response." If you adapt this batch content moderation prompt and keep the same parsing code, retain both instructions, because the text goes to the JSON parser untouched.